**We run a museum kiosk where visitors tap a flag to choose a language. How should that choice reach Claude? We also have a mode that converts German notes for Korean staff.**

Interpolate the visitor's selection into the system prompt at request time, so Claude doesn't have to infer it from the message. In the Python SDK:

```python
import anthropic

client = anthropic.Anthropic()
language = "Italian"  # chosen at runtime

message = client.messages.create(
    model="claude-opus-5-6",
    max_tokens=1024,
    system=f"Always respond in {language}, regardless of the language the user writes in.",
    messages=[{"role": "user", "content": "When does the museum close?"}],
)
```

For the staff mode, name both the language you are translating from and the one you want back: `Translate the user's message from German to Korean. Respond with only the translation.`